**Q: A teammate insists we acknowledge Zoom's RTMS webhook before doing any connection work. Is that the right order?**

Your teammate has it right. The `zoom-rtms` skill in the partner-built Zoom plugin (anthropics/knowledge-work-plugins on GitHub) warns that a Zoom Realtime Media Streams (RTMS) webhook handler must respond with HTTP 200 immediately. If the response is delayed, Zoom retries, and that creates duplicate connections. The skill's manual quick start sends the response first and only then calls `connectToRTMS`, the function that opens the signaling WebSocket. `RTMS_EVENTS` lists the start events:

```javascript
const RTMS_EVENTS = ['meeting.rtms_started', 'webinar.rtms_started', 'session.rtms_started'];

app.post('/webhook', (req, res) => {
  res.status(200).send();  // CRITICAL: Respond immediately!

  const { event, payload } = req.body;
  if (RTMS_EVENTS.includes(event)) {
    connectToRTMS(payload);
  }
});
```